**Admin controls for computer use**

Computer use, the beta feature that lets Claude take screenshots and work in approved apps, is off by default on Claude Team and Enterprise plans. Owners and Primary Owners can turn it on or off. They can also change the App access lists, which block or allow apps. Anthropic notes a limitation of these controls in plain terms: "The lists have gaps."